If a Claude Code plugin isn't updating on its own, check which kind of marketplace it came from. Automatic updates depend on the marketplace's auto-update setting, and most marketplaces that are neither official nor added from claude.ai start with it disabled. A third-party marketplace falls in that off-by-default group, as do a local development marketplace and the community marketplace.